Optional fields on a Claude connector's `custom_connection` form, where customers enter their own OAuth client, have defined behavior when left empty. A blank optional client secret makes Claude use the client ID as a public client. A blank optional client ID sends Claude to its standard order:

1. Anthropic-held credentials for that URL, if Anthropic holds any
2. Client ID Metadata Document (CIMD)
3. Dynamic Client Registration (DCR)